**If the API turns down one of my MCP server names after I move to Claude Opus 5.6, what's the fix?**

Rename that server. Renaming any MCP (Model Context Protocol) server that the API rejects is one of two MCP steps in a Messages API migration to Claude Opus 5.6. The other is for users of the MCP connector: pin your MCP tool lists, a feature that is in beta.

Both steps apply when the model you're leaving is Claude Opus 5.5, 5, 4.8, 4.7, 4.6, 4.5, 4.1, Claude Sonnet 5.5, or Claude Sonnet 5, so even a move from Claude Opus 5.5 includes them.